# Sending a first task to a self-hosted sandbox in Claude Managed Agents

This walkthrough uses the Python SDK on the Claude API, where Claude Managed Agents is in beta. A self-hosted environment is a work queue served by an environment worker, a process on your infrastructure that executes the agent's tool calls. You need an agent ID and the ID of a self-hosted environment.

From your own machine, create a session against the environment and send it a `user.message` event:

```python
import anthropic

client = anthropic.Anthropic()

session = client.beta.sessions.create(
    agent=agent_id,
    environment_id=environment_id,
)

client.beta.sessions.events.send(
    session.id,
    events=[
        {
            "type": "user.message",
            "content": [
                {
                    "type": "text",
                    "text": 'Write the output of "uname -a" to hello.txt in your working directory.',
                },
            ],
        },
    ],
)
```

The new session sits in the environment's queue until a worker claims it. When no worker is connected, the session does not fail. It remains queued.

After the agent has done the task, read the file on the worker host. For a Linux worker started with `ant beta:worker poll --workdir /workspace`:

```bash
cat /workspace/hello.txt
```

For a macOS worker started with `--workdir ~/workspace`:

```bash
cat ~/workspace/hello.txt
```

The `uname -a` output describes the kernel of the machine that ran the command. Seeing your own host's kernel in `hello.txt` is the evidence that the agent's tool calls executed there.

The session above attaches no resources. If you extend it, the only resource type that a self-hosted sandbox accepts is `memory_store`. Adding a `file` or `github_repository` resource makes the API refuse the session with a 400 error.